**Why block totals in Claude Code telemetry can mislead**

A high number of blocked tool calls on one computer doesn't prove that an organization's Enterprise Admin Console hook examined and rejected those calls. If the hook's `onFailure` is `block`, Claude Code blocks the call when the program isn't installed or times out, and `num_blocking` goes up anyway. The totals may also come partly from hooks the developer wrote, because all hooks for an event are counted as one group, and personal hooks run unless `allowManagedHooksOnly` is set. Both cautions apply to the `claude_code.hook_execution_complete` event in the organization's OpenTelemetry collector.